**An Excel file for auditors without copying from the chat**

Auditors can be given an Excel file that shows which documents support each SOC 2 control, with columns such as control ID, description, evidence documents, and coverage status. Building this control matrix does not require pasting text out of a conversation. The user asks for the spreadsheet to be created in the audit folder, and it is saved there, because Claude in the desktop app can write files straight to the folder during a Claude Cowork task.